**In-process and split-pane display modes**

In-process and split panes are the two display modes for Claude Code agent teams, the experimental feature in which a lead session coordinates other sessions called teammates. In-process mode keeps every teammate inside your main terminal and works in any terminal. Split-pane mode gives each teammate a pane of its own, so all output is visible at once and you can switch to a pane to interact directly. Split panes need tmux or iTerm2. On Windows, both Claude Code and tmux have to run inside WSL.